**Before tacking extras onto a laundromat bot's requests**

A laundromat chain's help bot calls `claude-opus-5-6` through the Anthropic TypeScript SDK. Its developer plans to add a few custom values through the options object passed last, assuming they will be blended with what each call already sends.

Two of those request options replace what the method would send:

- `query` overwrites any query parameters that the method sends, so those must be repeated inside it.
- `body` overwrites the entire body. On `client.messages.create()` that removes `model` and `messages`.

If the extra value is a header, neither applies. The `headers` option adds headers:

```typescript
const message = await client.messages.create(
  {
    max_tokens: 1024,
    messages: [{ role: "user", content: "When do you close?" }],
    model: "claude-opus-5-6"
  },
  { headers: { "X-My-Header": "value" } }
);
```

An extra body field on `create()` can sit beside `model`, under a `// @ts-expect-error` comment, which leaves the rest of the request intact.